An operations director wants to clear out leftovers from Claude's first months in the company Slack: test threads, outdated notes, and an abandoned daily report. Her first idea is to uninstall everything and start over, which would also wipe the work teams still use.

Claude Tag has five deletion controls, and choosing the smallest one that fits avoids that loss. From largest to smallest:

1. Disconnect a workspace or an Enterprise Grid, or uninstall the app, which deletes all of that workspace's data. On Enterprise Grid, an uninstall doesn't always delete it.
2. Remove a channel's scope, its entry of Claude settings, which deletes that channel's data recorded so far.
3. Set a retention policy, where the organization has the setting, which deletes inactive sessions.
4. Delete memory files, the notes Claude saves.
5. Delete a routine, a scheduled or run-once task.

Her outdated notes call for the fourth control and the daily report for the fifth.